**`allowedMcpServers` and `managed-mcp.json` stdio servers**

`allowedMcpServers` is Claude Code's allowlist for MCP (Model Context Protocol) servers. Claude Code 2.1.305 (October 20, 2026) changed it to stop filtering stdio servers in `managed-mcp.json` that use `${VAR}` only in `env`. As a result, a server of that kind that the allowlist left out loads on upgrade. To keep such a server off, use `deniedMcpServers`.